**Q: We're a Claude Enterprise org and I'd like to manage Claude Tag from C#, including setting a Bundle's instructions. Which Anthropic C# SDK release covers that?**

Setting instructions needs 13.9.0 or later. Claude Tag support was built up over several releases:

- **13.3.0 (2026-10-23)** added Claude Tag endpoints for Claude Enterprise organizations.
- **13.8.0 (2026-11-10)** added Claude Tag metrics to the analytics summaries and users reports, and `reply_mode` to Claude Tag Slack channel settings.
- **13.9.0 (2026-11-16)** added Update Bundle, which sets a Claude Tag Bundle's instructions, and began returning instructions on Bundle.

With 13.9.0 you can both write a Bundle's instructions through Update Bundle and read them back on Bundle.